**What is `message_delta` for, and can I count on seeing exactly one?**

*I handle `content_block_delta` already. This other delta turns up near the end of my Claude stream and has a `usage` field I want for a per-request report.*

The two deltas update different things. A `content_block_delta` updates one content block, whereas a `message_delta` reports top-level changes to the final `Message` object. A Messages API stream contains one or more `message_delta` events, so code that assumes a single one is too strict. For your report, note that the token counts in the `usage` field of `message_delta` are cumulative. Each event's counts already include what came before, so summing them across events overcounts. Replace your stored counts with the newer ones instead.